**Q: I leave the effort setting high in Claude for everything, even quick stuff like fixing typos or renaming headings. Does that cost me anything?**

It does, because higher effort uses more tokens. The effort level you select is one of the factors that affect your usage, so running routine jobs at high effort spends more than those jobs need. For tasks that don't call for Claude's most thorough responses, such as your typo fixes, choose a lower effort level. That conserves the context window (the amount Claude can work with in one chat) and your usage limits (how much you can use Claude over a period). Save the higher setting for work that needs thoroughness.